**Q: I'm new to Claude's thinking feature. My response has block types other than text. What are they, and can I throw them away before the next request?**

Keep them. A Claude API response can hold two kinds of reasoning block: `thinking` and `redacted_thinking`. A `thinking` block has a signature and, depending on the `display` setting, a summary of the reasoning or no text. In later requests, return each assistant turn exactly as you received it, `redacted_thinking` blocks included. Editing, reordering or dropping a block from a run of blocks causes a 400 `invalid_request_error`, and so does a truncated, altered or empty signature. Thinking blocks also stream. In that case, assemble the message with the SDK's helper so that the `signature_delta` event is preserved.